**What a skill under test is compared against**

An improved skill is compared with its earlier version, and a brand-new skill is compared with having no skill. In the improvement case, Claude copies the skill before editing it, using `cp -r <skill-path> <workspace>/skill-snapshot/`, directs a subagent to the copy, and has the results saved in `old_skill/outputs/`. In the new-skill case, the subagent gets the identical prompt without a skill path, and its results go to `without_skill/outputs/`. The skill-creator skill in Anthropic's anthropics/claude-plugins-official repository calls this comparison the baseline run.